Support staff for a recipe-import app hear that some imports go wrong, but the developer's alerting has never fired. It was wired to trigger when a job's state field changes to something that reads like an error.

No such value exists in Claude Managed Agents. A session's status is one of `rescheduling`, `running`, `idle` or `terminated`, and errors are not reported as a status. They surface as `session.error` events in the event stream that the session produces. The fix is to move the alert: the code that reads the stream watches for `session.error` and notifies the team from there. Status gives only indirect hints. `rescheduling` follows a retryable error, and `terminated` can mean either completion or an unrecoverable error, a difference the developer resolves by fetching the session.